# Code review: tool settings for a computer use agent on Claude Opus 5.5

The change under review points an agent at `claude-opus-5-5` on the Claude API. It keeps the computer use tool type `computer_20251124` with that version's beta header. It also adds a helper, shared by every model the team calls, that forces a tool call with this Messages API field:

```json
{"tool_choice": {"type": "any"}}
```

**Comment 1: the tool version will fail.** Claude Opus 5.5 on the Claude API returns a 400 `invalid_request_error` starting with `'claude-opus-5-5' does not support tool types: computer_20251124.` The beta header doesn't make an unaccepted version work. On a model that supports the computer use toolset, replace `computer_20251124` (or the older `computer_20250124`) with `computer_toolset_20260801`, then complete the remaining migration changes. The other option is an earlier tool version, if one is listed for the model and platform.

**Comment 2: the shared helper assumes forced tool use.** Some Claude models don't support it, and they reject both `{"type": "any"}` and `{"type": "tool", "name": "..."}` with a 400:

```text
tool_choice: type "tool" and "any" are not supported for this model.
```

The token counting endpoint applies the same rejection. Those models accept `auto`, which is the default, and `none`.

**Comment 3: suggested replacement.** For such models, set `tool_choice` to `auto` and pick a technique by purpose. If the aim is getting a tool called, request it in a `user` message and have the code verify that the call happened. Schema-valid tool inputs are the job of strict tool use. When the forced call existed only to obtain the response in a fixed JSON shape, use structured outputs.